# Code Review: Environment File for a Claude Code Harness

The file under review is loaded by a harness, a program that invokes `claude -p --output-format stream-json` and has no way to add further flags.

```bash
export CLAUDE_CODE_FORWARD_SUBAGENT_TEXT="1"
export CLAUDE_CODE_FULL_SIGN_IN_LINK="1"
export CLAUDE_CODE_GOAL_CHECKIN_MINUTES="2h"
```

**Line 1: approved.** This adds the text and thinking blocks of subagents to the stream-json output, matching the `--forward-subagent-text` flag. A harness that can't pass the flag is the case the variable exists for. Exporting it process-wide is also safe. The flag exits with an error when used outside non-interactive mode with stream-json output, whereas the variable is ignored there, so nested `claude` invocations keep working. It requires Claude Code v2.1.211 or later.

**Line 2: approved, with a version check.** The team's setup script reads values from the login URL, and `1` makes Claude Code print that URL in full. The same setting helps when a short login URL shows an error. It belongs in the shell, as here, or in user settings, and it requires v2.1.330 or later.

**Line 3: change requested.** This variable sets how long background work can keep an active goal waiting before Claude Code asks Claude to check on it. It takes whole minutes in plain digits, up to `10080` (one week). `2h` is treated as unset, so the default of `30` applies. The corrected line is:

```bash
export CLAUDE_CODE_GOAL_CHECKIN_MINUTES="120"
```

A value of `0` would turn check-ins off. The variable requires v2.1.234 or later.